**Counting tokens when a Claude API request summarizes and then answers**

If a request condenses the conversation into a summary before giving its reply, it goes through two passes instead of one. Anyone logging prompt sizes or cache reads for a session that uses beta compaction at a token threshold will want those passes separately. The response supplies the per-pass token figures in `usage.iterations`. In this Python snippet, `message` is the response and `token_counts` is your own function for extracting the numbers from a usage object.

```python
usages = getattr(message.usage, "iterations", None) or [message.usage]
parts = [token_counts(u) for u in usages]
```